`claude plugin details` in Claude Code inspects only plugins that are loaded. A plugin counts as loaded when it is installed, when Claude Code finds it in a skills directory, or when you pass it with `--plugin-dir` or `--plugin-url` in the same command. Naming any other plugin makes the command exit `1` after printing a message like this one for `formatter`:

```text
Plugin "formatter" not found. Run `claude plugin list` to see installed plugins, or pass --plugin-dir <path> to load one from disk.
```